**Q: `gcloud config get-value project` shows the right project, so my Python calls to Claude on Google Cloud (Anthropic managed) must be going through it, correct?**

Not necessarily. The `AnthropicGoogleCloud` Python client takes its project ID from the `ANTHROPIC_GOOGLE_CLOUD_PROJECT` environment variable, and gcloud can be set to a different project. Check the variable in the same terminal that runs your script:

```bash
echo "$ANTHROPIC_GOOGLE_CLOUD_PROJECT"
```

It should print the ID of the project that you or your admin prepared. If the client reports a missing workspace ID, set both variables again in that terminal, using your own IDs:

```bash
export ANTHROPIC_GOOGLE_CLOUD_PROJECT="my-project-id"
export ANTHROPIC_GOOGLE_CLOUD_WORKSPACE_ID="wrkspc_01AbCdEf23GhIj"
```